Tagging Claude traffic by end customer remains possible on Amazon Bedrock, Vertex AI and Microsoft Foundry, within limits: Bedrock takes a user profile ID on certain models and endpoints only, and Foundry requires a deployment hosted on Anthropic. Setup happens off the cloud platform. First, create each customer's profile in a Claude API organization; Bedrock and Vertex AI users may pick an organization on Claude Platform on AWS instead. Next, link the cloud account to that organization, and only then start sending IDs. The detour is needed because none of the three platforms has the `/v1/user_profiles` endpoints.